# Interview questions for a retrieval engineer using Voyage AI with Claude

These questions suit a role that builds RAG (retrieval-augmented generation) for Claude on Voyage AI embeddings, the vectors that make semantic search possible. Each comes with what a strong answer contains.

**A user types "Which rivers flood in spring?" and you set `input_type="query"`. What text is embedded?**
The candidate should say that Voyage AI prepends a prompt, producing "Represent the query for retrieving supporting documents: Which rivers flood in spring?"

**How does that differ for the corpus?**
Corpus texts use `input_type="document"`, whose prompt is `"Represent the document for retrieval: "`. A passage beginning "Apple's conference call to discuss fourth fiscal quarter results..." is embedded as "Represent the document for retrieval: Apple's conference call to discuss fourth fiscal quarter results...".

**What number format arrives if `output_dtype` is never mentioned?**
The default is `float`, meaning 32-bit (4-byte) single-precision values, which give the highest precision and retrieval accuracy.

**What does quantization save?**
Quantization converts values to a lower-precision format. Storage, memory and costs fall by 4x with 8-bit integers and by 32x with 1-bit binary values. A careful candidate adds that only supported models offer it.

**In binary quantization, what happens to a value of exactly 0?**
It becomes a binary zero, along with every negative value. Only positive values become ones.

**Pack 0, 1, 0, 0, 1, 1, 0, 1 into a byte.**
The leftmost bit is the most significant, so the byte is 01001101. For `ubinary` it converts directly to the unsigned integer 77. For `binary` the offset binary method gives the signed integer 77 - 128 = -51.